**An early return ends tool execution too**

If the developer's event loop for a Claude Managed Agents session returns at the first dropped stream, custom tools stop being executed as well. The cause is the order of statements in the Python session tool runner pattern: `running.cancel()` comes directly after `await follow_session(client)`, where `follow_session` is that loop. It has to reconnect until the turn has ended. The cancelled task, started in a Python 3.11+ `asyncio.TaskGroup`, is `runner.until_done()`.

```python
runner = client.beta.sessions.events.tool_runner(session.id, tools=[run_tests], max_idle=None)
async with asyncio.TaskGroup() as group:
    running = group.create_task(runner.until_done())
    await follow_session(client)  # reconnects until the turn is over
    running.cancel()
```